**Q: I'm testing my MCP server and one client pads the name header with extra spaces. My strict string comparison calls that a mismatch and rejects it. Am I being correct or too picky?**

Too picky. MCP SEP-2243 (created 2026-02-04) makes Streamable HTTP servers check that standard headers such as `Mcp-Name`, which mirrors `params.name` or `params.uri`, match the request body, but surrounding whitespace does not count as a difference. Its conformance tests say a server MUST accept `Mcp-Name:  foo ` when the body has `"params": {"name": "foo"}`. Trim the header value per the HTTP spec, then compare. A real mismatch, such as `Mcp-Name: foo` against `"name": "bar"`, is still rejected with 400 and `-32001`. The SEP is a historical record; the current MCP specification is authoritative.